Claude for Excel helps a user understand a complex spreadsheet model. The user can ask it to trace assumptions, explain formulas, or walk through how a number was derived. One example prompt is "Walk me through how the revenue number in cell C42 is calculated." Answers come with cell-level citations, and clicking a citation navigates to the referenced cell in the workbook. The add-in is generally available on Pro, Max, Team, and Enterprise plans.